**Two hook-related additions to Claude Code in summer 2025**

Hook commands in Claude Code received a new environment variable for the project directory on July 23, 2025. Version 1.0.58 introduced it under the name `CLAUDE_PROJECT_DIR`. A setting for disabling all hooks followed less than two weeks afterward: on August 4, 2025, Claude Code 1.0.68 shipped it as `disableAllHooks`.